**The `text_editor_code_execution_tool_result` block**

In the beta Messages API of the Claude API, a `text_editor_code_execution_tool_result` block needs `content` and `tool_use_id`, while `cache_control` is optional. Four objects can fill `content`: an error, a view result, a create result or a string-replace result. The create result has type `text_editor_code_execution_create_result` and a boolean field named `is_file_update`.

```json
{
  "type": "text_editor_code_execution_tool_result",
  "tool_use_id": "srvtoolu_abc123",
  "content": {
    "type": "text_editor_code_execution_create_result",
    "is_file_update": false
  }
}
```